Reviewing a large backend, a freelance developer wants to hide the parts that don't matter today and leave notes on the few that do. A code map playground, built from the code map template in the playground skill of Anthropic's Playground plugin (claude-plugins-official repository), is arranged for that. A playground is a single HTML file with controls, a live preview and a generated prompt. In a code map the preview is an architecture diagram drawn on an SVG canvas. The developer clicks a component to add a comment, and each comment becomes part of the generated prompt. Two kinds of filter narrow the view: layer filters and connection filters, which let him concentrate on a specific part of the system.